# Updating an Environment with the Claude API

The Claude API's beta Update Environment method changes the configuration of an environment that already exists. It is a POST request to `/v1/environments/{environment_id}`, and the path parameter `environment_id` is a string that picks out the environment to change, for example `env_011CZkZ9X2dpNyB7HsEFoRfW`.

The request body accepts five parameters:

- `config`, the updated environment configuration
- `description`, the updated description
- `metadata`, key-value pairs supplied by the user
- `name`, the updated name
- `scope`, the visibility of the environment

None of the five is required. A body that carries a single field is a valid update, as in this one:

```json
{"description": "Python environment with data-analysis packages."}
```

Renaming works the same way, through the `name` field. A new name must have a length of at least 1 and at most 256, so an empty string is too short to serve as a name, while `python-data-analysis` is well within range.

A successful call returns a `BetaEnvironment` object. This is the unified resource for environments: cloud environments and self-hosted environments both come back in this one form. Its fields include `id`, `name`, `description`, `metadata`, `config` and `scope`, along with `type`, which has the value `"environment"`, and the fields `archived_at`, `created_at` and `updated_at`. A client can therefore read the `name` or `description` in the response of the same call that changed it.